The footer of the Operations Command Center, the dashboard made by the morning-plant-pulse skill in Anthropic's Claude for Manufacturing plugin, is a single line:

```
Generated by morning-plant-pulse — Manufacturing · <N> production days stored
```

Here `<N>` is the count of stored production days. That count is printed from the `query`, and it sits in the figures block together with the rest of the numbers on the page.